Samir runs cleanup chores on a scratch machine with Claude Code's prompts switched off through `--dangerously-skip-permissions`. One afternoon the run stops and asks for approval anyway. The command would wipe his home directory, and it contains a `$(…)` substitution. He wonders whether the flag is broken.

It is working as designed. Claude Code 2.1.208 (July 14, 2026) made catastrophic removals such as `rm -rf ~` prompt when they appear in commands containing `$(…)`, backticks or `<(…)`. The prompt appears both under `--dangerously-skip-permissions` and in auto mode. The change matched the plain form of the command, so shell substitution syntax no longer let such a removal go unprompted.

Samir reads the full command and declines it. For unattended jobs on 2.1.208 or later, he now plans for a pause whenever a removal of this kind comes up.